**Niklas Gustavsson's Code with Claude session on guardrails**

Niklas Gustavsson's Code with Claude session, "Coding is no longer the constraint: scaling DevEx to teams and agents at Spotify," presented Spotify's bets on developer experience (DevEx) for agents. Among them was a position on guardrails: in Spotify's view, "firmer guardrails are accelerators, not constraints." Gustavsson spoke as the company's Chief Architect & VP of Engineering.